EFS, short for Enterprise Frontier Safeguards, places retained prompts and responses in a Cloud Storage bucket that sits in the platform's own Google Cloud project. A platform here is a company that serves Claude to its own customers, called end customers, from a Google Cloud project. Such a company can offer EFS to those end customers on Claude models on Google Cloud (Google managed). The release stage is beta, which appears under the name Preview in Google Cloud's terminology.